**Troubleshooting: a custom status line or `@` autocomplete stopped working in Claude Code**

*Symptom.* You configured `statusLine` (a custom status line) or `fileSuggestion` (a custom command behind `@` file autocomplete). Now the status line is missing, or `@` shows the built-in suggestions, and nothing told you why.

*Cause.* Claude Code puts both keys through two gates, always in the same order.

The first gate turns them off entirely. It closes in either of these cases:

- Managed settings, the ones your organization deploys, set `disableAllHooks`.
- The folder isn't trusted. The workspace trust rule here is the same one that governs hooks in settings files.

The second gate narrows them to managed settings, so only your organization's value is read. Any one of three conditions triggers it:

- `allowManagedHooksOnly` is set.
- `disableAllHooks` is `true` somewhere other than managed settings, once settings precedence has been applied.
- Claude Code was started with `--safe-mode`.

Narrowing is silent: Claude Code skips your value and prints no warning. When managed settings have no `statusLine` of their own, the status line is disabled. When they have no `fileSuggestion`, `@` autocomplete falls back to the built-in file suggestion.

*What to check, in gate order.*

1. Confirm that the folder is trusted, and ask your administrator whether managed settings set `disableAllHooks`.
2. Look at the command that launched the session for `--safe-mode`.
3. Search your user, project, and local settings files for `disableAllHooks`, and work out which value wins by precedence.
4. Ask whether managed settings set `allowManagedHooksOnly`.